# Worked example: reviewing a new helper in the Anthropic Python SDK

Suppose a pull request to anthropics/anthropic-sdk-python adds a helper under `lib/tools/` with sync and async versions. A reviewer applying the repository's `CLAUDE.md` might leave these comments.

**"The async class defines `aclose()`."** Methods on an `Async*` class keep the sync name, as `AsyncAnthropic.close()` does, so it becomes `close()`. The spelling `aclose` is reserved for cases where an outside protocol, such as `httpx2.AsyncByteStream`, names it.

**"The async function next to the sync one starts with `a`."** A function's async twin is named `async_<name>`, following `to_httpx_files` and `async_to_httpx_files` in `_files.py`.

**"It takes an id the caller got from an object."** When the caller already holds the data as an object, the parameter is that object. Accepting only the id makes the helper fetch the same thing again. The reviewer also checks that no existing public function or parameter does this job and that keyword names are final, because they become part of the public contract once shipped.

**"Logic other tools also use is in a private class at the top of this file."** It moves to a shared module such as `lib/tools/_files.py`. The classes readers came for go first, and small internal helpers go last.

**"It adds two `anthropic-beta` values but uses one feature."** A helper adds the value for a beta feature it uses, merged with the caller's, just as a beta API's method joins its default with `betas` and lets `extra_headers` override it. The unneeded value is dropped, since a beta changes how the API behaves.